While Claude Code is partway through a long test-suite rewrite, Omar, a QA engineer, wonders which fixture directory they agreed on earlier. He has been either waiting for the turn to end or pressing `Ctrl+C`, which interrupts the running operation.

He can do neither and run `/btw` instead. This command asks a side question without adding to the conversation history, and it is available while Claude is processing a response:

```
/btw which fixture directory did we agree on?
```

The side question runs independently, and the main turn continues uninterrupted. It sees everything in the conversation so far, with one exception: the reply Claude is still writing. A question about the agreement made earlier works, but a question about the content of the unfinished reply has to wait until that reply is complete.